**Q: Any real numbers on how much context a document-reading Claude agent uses if I leave it unmanaged?**

The Claude Cookbook context engineering notebook (March 20, 2026) reported one such run. Its baseline research agent, with no context management configured, finished in 5 turns, made 8 file reads, recorded 2 notes and peaked at 335,279 tokens of context. Each document was about 40K tokens with its appendix tables.

```
└─ completed: 5 turns, peak ctx 335,279, final ctx 335,279, 0 context event(s)
```

That total stayed within the 1M-token window that Claude Sonnet 4.6 and Claude Opus 4.6 provide, so the agent read the full corpus and wrote its synthesis without hitting a hard wall. It went well past 200K tokens, where earlier models would have stopped the run.